**Handling explicit nulls from the National Weather Service API**

Alert fields without a value arrive from the National Weather Service API as explicit nulls: the key is present and its value is null. A default passed to Python's `dict.get` does not help, since it applies only when the key is absent. The Model Context Protocol (MCP) weather server tutorial for the Python SDK (2.4.0 or higher) therefore puts the fallback after the `or` operator. Its `get_alerts` tool reads each alert's properties dictionary, `props`, with expressions of the form `props.get("event") or "Unknown"`.

```python
event=props.get("event") or "Unknown",
instructions=props.get("instruction") or "No specific instructions provided",
```